**Missing "don't ask again" and the artifact edit card**

VS Code users of Claude Code who could no longer find "don't ask again" on certain artifact permission prompts were seeing a change from September 10, 2026: version 2.1.268 dropped the choice from some of those prompts so that they behaved as the terminal does. Terminal users saw a different change, a card listing who can open the artifact and how many documents are involved. That card was the new artifact data-edit permission prompt.